After two car-wash chains merged, one developer ended up owning both companies' scripts for tracking Claude spend. The chains were set up differently, and one script still reads the older reports. She wants a single tool and had planned to reuse one key for both.

The Usage and Cost Analytics API on Claude Platform is the target, and its page addresses both problems: `https://platform.claude.com/docs/en/manage-claude/usage-cost-analytics-api.md`.

Credentials are documented for each organization type and platform. She identifies the organization type and platform of each chain and looks up the credential for each, rather than assuming that one key fits both.

For the script on the legacy reports, the page has a migration table for moving to this API, and she works through it while rewriting. The usage and cost endpoints use a beta header, which the merged tool must send.